**Q: Huge request volume, needs to be fast, and we can verify the outputs. How much do we give up with the smallest model?**

That description matches Claude Haiku 5.5, which suits high-volume and latency-sensitive work whose outputs can be checked.

Anthropic's GPQA Diamond results show the size of the trade. At its default `medium` effort, Haiku 5.5 reached 85% accuracy, while Claude Opus 5.5 and Claude Sonnet 5.5 each reached 91%. Its cost per correct answer was about a twentieth of Opus 5.5's and about a tenth of Sonnet 5.5's. On that benchmark you give up six points of accuracy for a large cost reduction. Price it on your own traffic as cost per completed task, because failed attempts are billed too.